**`workspaceId`, `workspace_id` and `WorkspaceID` by language**

`workspaceId` is the constructor value for the workspace in the TypeScript and PHP clients of Claude Models on Google Cloud (Anthropic managed), paired with `project`. Python and Ruby spell the pair `project` and `workspace_id`, and Go uses `Project` and `WorkspaceID`. In each of these beta clients, a value handed to the constructor takes precedence over the matching environment variable, such as `ANTHROPIC_GOOGLE_CLOUD_WORKSPACE_ID`. In Go:

```go
client, err := googlecloud.NewClient(ctx, googlecloud.ClientConfig{
	Project:     "my-project",
	WorkspaceID: "wrkspc_...",
})
```